When a desired trademark is unavailable, a reasonable competitor turns to substitutes that are conventional for the category. For the illustrative smart-home mark `NEXUS HOME`, those fall into at least four groups: sound-alikes of the root (`NEKSUS`, `NECTIS`), variants on a component word (`HOUSEHOLD`, `CASA`), assistant-style names from the same product category (`SIRI`, `CORTANA`) and category synonyms (`BRIDGE`, `GATEWAY`). Anthropic's claude-for-legal repository calls such groups adjacent families in its `/ip-legal:clearance` trademark skill.